Because a self-hosted Claude Managed Agents database backup is encrypted, having the dump file isn't enough to restore it. You also need the backup key made at the same time as the backup. Restore commands call the two files `cma_server-<old-version>.dump.age` (the backup) and `cma-backup.agekey` (the key), and you substitute their real paths. Decryption is done by `age`, which must be at version 1.4.0 or later.